Thinking tokens on the Claude API are billed as output tokens once, at the time they are generated. A further charge arises on models that keep thinking blocks from previous assistant turns, such as Claude Opus 4.5 and Claude Haiku 5.5. There the kept blocks become part of the input of later requests and are billed as input tokens, like the rest of the conversation history.